**Agent Skills in the Claude Agent SDK**

Agent Skills extend Claude with specialized capabilities. In a Claude Agent SDK session, Claude invokes a skill when it is relevant to the work at hand. Each skill is packaged as a file named `SKILL.md`, which holds the skill's instructions and its description, and a skill can also carry supporting resources, which are optional.